The fullscreen renderer offer in Claude Code is a one-time offer that some setups had been excluded from. Version 2.1.239 added it on Bedrock, Vertex, Foundry and the other previously excluded setups. That release also changed the starting state for those environments: new installs of Claude Code there now start in fullscreen.